**Worked example: an unexplained runtime failure in a Zoom Windows Meeting SDK app**

Suppose a developer has a C++ application built on the Zoom Windows Meeting SDK. It compiles in Visual Studio without errors, so by the definitions in the troubleshooting checklist of the partner-built Zoom plugin for Claude (in anthropics/knowledge-work-plugins on GitHub), this is a runtime issue: a problem that appears when the executable runs. The developer has worked through the checklist's specific entries, and none of them explains the failure.

The first move is to gather what the SDK has already recorded. The checklist says to check the SDK logs, and it names the folder as `%APPDATA%\Zoom\logs\`, so the developer opens that directory.

Next comes output from the application itself. The checklist's method for enabling debug output is to put `std::cout` statements in all callbacks, meaning the methods that the SDK calls when something happens. For this application that covers the methods implemented from `IAuthServiceEvent` and `IMeetingServiceEvent`, two interfaces for which the checklist counts 6 and 9 pure virtual methods respectively. If the printed lines never appear, the plugin's Windows Message Loop guide is the related document, since the checklist describes it as covering "Why callbacks don't fire".

Should the logs and printed output leave the cause unclear, the checklist's final fallback step sends the developer outside the plugin, to the Zoom Developer Forums at https://devforum.zoom.us/.